**Did the model see the broken request?**

Overnight, a ski resort's snow report generator failed several times while waiting on slow avalanche sensor readings. The developer wonders whether Claude got confused partway through writing, and considers rewording the prompt.

The status code answers the question. The generator uses async tools on the Claude Messages API, where a call can report that it is running and deliver its result later. A request that misuses them is rejected with a 400 `invalid_request_error`, and the API returns it before it calls Claude. The wording of the prompt played no part, so the place to look is the request's `tools`, `messages` or parameters.

One more status belongs in the handler if the generator runs on a message thread: a request that sends a result can also return a 404 `thread_not_found`. Batch processing behaves differently again, ending such requests with an `errored` result.